`installation_preference` is the body parameter of the Set Plugin Installation Setting endpoint in the Claude Plugins API, which is available to Claude Enterprise organizations only. It states the installation setting that the target, either the whole organization or one RBAC Group, is to hold for the Plugin. Its type is `BetaPluginInstallationPreference`, and it takes one of four values: `required`, `auto_install`, `available` or `not_available`.

```json
{
  "installation_preference": "required"
}
```